A Swift developer making a journaling app for Mac and Vision Pro has written all the text features against Apple's `LanguageModelSession`. For the year-in-review essay, they want Claude to do the writing, and they have started sketching a separate networking layer for it.

That layer may be unnecessary. On June 9, 2026, Anthropic released a Swift package in beta that adds Claude as a server-side `LanguageModel` in Apple's Foundation Models framework. Claude is called through the same `LanguageModelSession` API as Apple's on-device model, so the essay feature can follow the pattern the rest of the app already uses.

The developer adds the package and uses Claude as the `LanguageModel` for that feature's session. Two conditions apply: Claude runs server-side, not on the device, and the release covered iOS 27, macOS 27, visionOS 27, and watchOS 27 (beta).